A founder who handles operations has a folder full of customer call transcripts and a product review coming up. She also rebuilds the same metrics summary by hand every week.

Anthropic's Founder's Playbook assigns both jobs to Claude Cowork, which it describes as the Claude surface for knowledge work that takes time: pulling from many sources, making sense of them, and producing a finished doc, deck, or spreadsheet. The guide recommends it because it offers folder access, connectors, skills, and scheduled runs.

Following the guide's examples, she can turn the transcript folder into a themed findings doc. She can also set a standing Monday-morning task that pulls metrics from her connected tools and drops a weekly KPI (key performance indicator) brief into a shared folder. Before a fundraise, the guide suggests building a competitive landscape from a dozen vendor sites.